Priya maintains an internal dashboard and has been handed a chat identifier, `claude_chat_abc123`, by a colleague. She wants to see what was said in that one conversation and which files were attached, without asking anyone to copy and paste it for her.

The Claude Compliance API has an endpoint for this, called Get chat messages. It retrieves the message history and the file metadata for one specific chat. The chat is named in the URL through the path parameter `claude_chat_id`, which is a tagged ID: a string whose prefix shows what kind of object it identifies, as in `claude_chat_abc123`.

```
GET /v1/compliance/apps/chats/claude_chat_abc123/messages
```

For attachments, the response gives metadata about the files. The contents of an uploaded file come from a separate download endpoint, `GET /v1/compliance/apps/chats/files/{claude_file_id}/content`.